**Comparing the Tool Groups in Shapes MCP**

Shapes MCP is the connection offered by the Shapes plugin in the Claude Marketplace. It gives Claude direct access to an organization's live HR data, which users can then analyse in Claude. The plugin's listing shows 24 tools, and their names sort into four groups.

| Group | Count | Tools |
|---|---|---|
| Employees and organization | 8 | `get_employees`, `get_employee`, `get_current_user`, `get_employee_field_types`, `get_employee_field_values`, `get_entities`, `get_profile_picture`, `employee_insights` |
| Hierarchy | 2 | `get_reporting_chain`, `search_in_hierarchy` |
| Performance reviews | 5 | `get_performance_review_cycles`, `get_performance_review_participants`, `get_performance_review_reviewers`, `performance_review_cycle_insights`, `performance_review_participation_insights` |
| Time off and attendance | 9 | `get_time_away_bookings`, `get_time_away_reasons`, `time_away_insights`, `get_time_away_reason_policies`, `get_time_away_policy_assignments`, `get_time_away_balance`, `get_time_away_days_grants`, `get_time_away_holidays`, `get_attendances` |

Time off and attendance is the largest group. Eight of its nine tools contain `time_away` in their names, and `get_attendances` is the exception. Hierarchy is the smallest group, with two tools.

The names also follow patterns that cut across the groups. Nineteen of the 24 begin with `get_`. Four end in `_insights`: `employee_insights` in the employee group, `time_away_insights` in the time-off group, and both `performance_review_cycle_insights` and `performance_review_participation_insights` in the performance review group. That makes performance reviews the only group with two such tools, while the hierarchy group has none. The remaining name, `search_in_hierarchy`, is the only one that begins with `search_`.

Two pairs of names are easy to confuse. `get_employees` and `get_employee` differ only by the plural ending, and `get_time_away_reasons` is a separate tool from `get_time_away_reason_policies`.